Moving to **Chat and Cowork unified** shifts where Claude Science (beta) lives for a Team or Enterprise organization that had been using it in Cowork only. After the move, Claude Science runs in chats instead of Cowork tasks. Members can still open their earlier Cowork tasks. To continue the work from one of those tasks, a member adds the task's files to a new chat.